The YAML frontmatter of an Agent Skill's `SKILL.md` file has two required fields, `name` and `description`. Together they make up the Skill's metadata, the part that is pre-loaded for Claude at startup. A minimal frontmatter block looks like this:

```yaml
---
name: processing-pdfs
description: Extracts text from PDF files. Use when a request involves reading a PDF.
---
```

Both fields must be present, and each has its own limits on length and content.